The dashboard of a Ruby fitness-coaching app counts how many turns each speaker took. Since the upgrade, the counts come out empty.

Two behaviors of the Claude API Ruby SDK v2 (API version `2026-10-21`) are involved. `Anthropic::MessageParam` is now a union of one class per role, so `message.is_a?(Anthropic::MessageParam)` is `false`. A `when Anthropic::MessageParam` branch and `messages.grep(Anthropic::MessageParam)` still match. Also, an instance built with `.new` has no `:role` in its `to_h`, and `message[:role]` is `nil`, while `message.role` still returns the role. The fix is to filter with `grep` and read the method:

```ruby
# Before
typed = messages.select { _1.is_a?(Anthropic::MessageParam) }
roles = typed.map { _1[:role] }

# After
typed = messages.grep(Anthropic::MessageParam)
roles = typed.map(&:role)
```